**Q: Someone told me DoorDash has an in-house platform for running Claude sessions in the cloud, and that its code review agent sits on the same thing. Is that accurate?**

Yes. The platform is called Flex, and DoorDash built it internally using the Claude Agent SDK and Claude models. Co-founder and CTO Andy Fang described it to Boris Cherny, creator of Claude Code at Anthropic, in an Office Hours conversation. He called Flex an infrastructure investment that provides VMs (virtual machines) in the DoorDash cloud. On those VMs, people can spin up Claude sessions that are "blessed by security" and have access to the right type of tools, which lets them fire off Claude sessions in the cloud. Fang said DoorDash's AI code review agent is powered on top of that platform as well.